**How do I tell a Claude Managed Agents session what "finished" means, so it keeps going until the work is actually good?**

Define an outcome. In Claude Managed Agents (beta, header `managed-agents-2026-04-01`), an outcome gives a session two things: a picture of what the end result should look like, and a way to measure the quality of that result. The agent treats this as its target. It produces work, evaluates the work, revises it, and repeats that loop until the outcome is met or its iterations run out.

A typical outcome pairs a description such as "Build a DCF model for Costco in .xlsx" with a rubric, which is a markdown list of criteria that the finished spreadsheet has to satisfy.